**`OpenTelemetry = false` and `ANTHROPIC_OPEN_TELEMETRY=false`**

`OpenTelemetry = false` and `ANTHROPIC_OPEN_TELEMETRY=false` are the two switches that disabled the OpenTelemetry tracing added in version 0.2.0 (2026-10-14) of Anthropic.GoogleCloud, the Google Cloud package of the Anthropic C# SDK. They were alternatives, and either one turned the tracing off. The first was supplied when initializing the client in C#:

```csharp
OpenTelemetry = false
```

The second was a value to set rather than a client initialization option:

```
ANTHROPIC_OPEN_TELEMETRY=false
```